**Briefing: what Sosa Governor does and when its hooks run**

*What it is.* The Claude marketplace carries a plugin called Sosa Governor, which supplies SOSA governance for Claude Code. Spelled out, SOSA is Supervised, Orchestrated, Secured, Agents.

*Stated functions.* The listing credits Sosa Governor with four functions:

- Token budgets are tracked.
- Audit logs are maintained.
- MCP tool calls are classified by their impact level.
- High-impact actions are subject to approval gates, which the plugin enforces.

*Hooks.* A hook is a component that runs at a particular moment rather than when a user asks for it. Sosa Governor includes three hooks, and each one is named for the moment at which it runs. Arranged in the order in which they would occur around a single tool call, they are as follows:

1. SessionStart runs when a session starts.
2. PreToolUse runs before a tool call.
3. PostToolUse runs after a tool call.

Two of the three hooks are tied to tool calls, one on each side of the call, and the remaining hook is tied to the start of the session. The marketplace listing gives the timing of each hook and separately gives the plugin's four functions, but it does not say which hook carries out which function.